Nine tests in a payroll assistant's suite fail after the team tries `claude-opus-5-6` through the OpenAI Python SDK. Each test sends a bad request on purpose and compares the failure's wording, character for character, with a sentence saved from OpenAI.

The tests assert on something that is not promised. The OpenAI SDK compatibility layer, which serves official OpenAI SDK clients at `https://api.anthropic.com/v1/`, keeps its error format consistent with the OpenAI API, but the detailed messages inside are not equivalent to OpenAI's. Anthropic's guidance is to use error messages only for logging and debugging.

The fix is to remove the string comparisons and write the message to the test log, where a person can read it. Where a status is specified, assert on that: for example, setting `n` to anything other than 1 returns a 400 error. The layer is primarily for testing and comparing models rather than long-term production use.